# Jira and Confluence in Claude Tag: how the connection works

Claude Tag reaches Atlassian Cloud through a connector called **Jira & Confluence**, which an admin adds in the organization's settings. In any channel where the connector is on, Claude can read and search Confluence pages, and it can read Jira issues, comment on them and update them. Both products are served by a single credential as long as they live on the same Atlassian site.

Three properties define the connector.

**It is an HTTP API connection.** The connector makes calls to the Jira and Confluence HTTP APIs. It is neither an MCP server nor the personal connector that a member might have on claude.ai. Access to the APIs is only part of the setup: Claude also has to know how to call them, so the admin pairs the connector with plugins that cover Jira and Confluence. Those plugins are added on the **Skills and plugins** tab.

**It sees what its Atlassian account sees.** Whatever the account behind the credential can read, the connector can read too. For that reason the credential should belong to an Atlassian account created just for Claude, with an address such as `claude@yourcompany.example.com`. The admin adds this dedicated account to the Jira projects and Confluence spaces that Claude should reach, and Claude's reach is then exactly what was granted.

**Its credential is applied outside the sandbox.** The Agent Proxy injects the Atlassian credential at the network boundary.

A request in a channel where the connector is on looks like this:

```text
@Claude can you read PROJ-123 from Jira?
```

Atlassian's audit log records the resulting call under the dedicated account.